A typical engineer's output for a whole year is the comparison Rodrigue Schäfer, Delivery Hero's Vice President of Platform, drew for what one agent delivered each day: over 100 merged pull requests. In the company's Claude case study, that volume was reported as about 9% of all pull requests at Delivery Hero, reached while only about 15% of its engineers had started using the agent. The agent in question is Herogen, Delivery Hero's autonomous software delivery agent.